Yusuf ships two side projects, a chess-opening explainer and a houseplant care bot, and each lives in its own Claude Console organization. His idea is to point his Claude Ultra plan's included API credits at the chess organization one month and the plant organization the next.

The link doesn't work that way. Each Claude plan links to one Console organization, and each Console organization can receive credits from one plan. After linking, a subscriber can't change the organization; that takes a request to support.

Yusuf should decide up front where he will build and link that organization in the **API credits** section on claude.ai. If he wants both projects on the credits, he can run them both in the linked organization, where all covered usage draws from the same balance. Giving each project its own workspace with a spend limit caps what either one can use.